**How long can a Claude stream stay silent before the Python SDK gives up, and can I lift that cap without touching my ordinary calls?**

Five minutes is the default: in the Anthropic Python SDK, a stream that has already started fails after 5 minutes with no data. To change the limit, pass `timeout` to `with_options()` on the streaming request. `None` means no limit.

```python
from anthropic import Anthropic

client = Anthropic()

stream = client.with_options(timeout=None).messages.create(
    max_tokens=1024,
    messages=[{"role": "user", "content": "Write a long report."}],
    model="claude-opus-5-6",
    stream=True,
)
```

Use this per-request form if your other calls should stay as they are. A `timeout` set on the client also changes the limit for non-streaming requests, which otherwise time out after 10 minutes.